A client toolset on the Claude API is a single `tools` entry that declares a fixed group of member tools. Anthropic defines each member's name, description and input schema, and your application runs every call. The computer use tool and the browser use tool are both client toolsets. The entry has no `name` field, since the dated `type` determines the member names. Only a new dated `type` brings new members.

```json
{ "type": "browser_toolset_20260801" }
```